**Getting Auto mode verdicts through a Bedrock-bound gateway**

In Claude Desktop's Auto mode, a safety check reviews Claude's actions and blocks risky ones, and on an LLM gateway deployment the model provider does that review by default. When the gateway's upstream is Amazon Bedrock, the request format decides whether the review survives the trip. Requests sent in the InvokeModel format can carry it, and so can requests sent to an endpoint implementing the Anthropic Messages API, with Amazon Bedrock Mantle as one example. The route to avoid is the Converse API, which fails to pass the review through.